**Setting the internal tools aside, what changed in an individual engineer's day at Delight.ai after Claude Code arrived?**

Clara Park, the software engineer Anthropic interviewed for its Delight.ai case study, answered: "Volume, mostly." She used to get through one or two tickets a day. Now she can hand something off to Claude Code, step away, and come back when it's done.

Her approach to architectural decisions changed too. Park said she used to take those questions straight to her manager or a senior engineer. She now works through them with Claude Code first and arrives at that conversation with options already on the table.